**Is there a way to build Mentimeter presentations from inside Claude, and does it cost anything?**

Yes. The Claude marketplace lists a plugin called Menti, made by Mentimeter, at claude.com/marketplace/plugins/menti. Its short description is "Make Mentimeter presentations", and the page has an "Add to Claude" link for adding it. On price, Mentimeter's listing says: "Create interactive presentations for free with Menti." That wording is Mentimeter's own claim about the plugin. The listing sums up the product's purpose with the line "Turn presentations into conversations with Menti by Mentimeter."